**Q: I'm new to this project and have no idea which parts nobody has tested. Can the Quality Supervisor plugin for Claude show me where the holes are in our Qase project?**

That job belongs to `analyzing-test-coverage`, one of the eight analysis components in Quality Supervisor. Its stated purpose in the Claude marketplace listing is to "Find where a Qase project's test coverage is thin."

The listing names the kinds of questions that it is meant for: test coverage or coverage gaps, what isn't tested, untested areas, and what is missing tests. A question such as yours, about which areas of a Qase project lack tests, falls within that list.